**DeBank and TRES name their chains differently. How does the `tres-asset-balance-validation` skill translate between them?**

This skill from the TRES Finance plugin for Claude Code uses a fixed table that maps DeBank's `chain` ID to a TRES platform:

| DeBank `chain` | TRES platform |
|---|---|
| `eth` | ETHEREUM |
| `arb` | ARBITRUM |
| `op` | OPTIMISM |
| `matic` | POLYGON |
| `base` | BASE |
| `bsc` | BNB (Binance) |
| `avax` | AVALANCHE |
| `ftm` | FANTOM |
| `xdai` | GNOSIS |
| `era` | ZKSYNC |
| `celo` | CELO |
| `linea` | LINEA |
| `scrl` | SCROLL |
| `mnt` | MOONBEAM |

Several IDs differ from the platform name: `matic` is POLYGON, `xdai` is GNOSIS, `era` is ZKSYNC, and the skill lists `mnt` as MOONBEAM. The mapping supports chain-aware matching of balances.